Delete External Key can be called on the Claude API at `api.anthropic.com` with curl. The request uses the `DELETE` method, puts the External Key's ID in the path, and authenticates by sending the API key as a Bearer token in the `Authorization` header:

```bash
curl https://api.anthropic.com/v1/organizations/external_keys/$EXTERNAL_KEY_ID \
    -X DELETE \
    -H 'anthropic-version: 2026-10-21' \
    -H "Authorization: Bearer $ANTHROPIC_API_KEY"
```

The call is rejected if a workspace still references the external key config.